**Claude Fable model strings and limits?**

Three Claude Fable models are current on the Claude API, each identified by an alias, which is the short model ID you use in your code:

| Model | Alias |
|---|---|
| Claude Fable 5.2 | `claude-fable-5-2` |
| Claude Fable 5.1 | `claude-fable-5-1` |
| Claude Fable 5 | `claude-fable-5` |

All three are Active, and their size limits match: a context window of 1M tokens and a maximum output of 128K tokens. To read those limits live, call the Models API. With the Python SDK, where `client` is your API client:

```python
m = client.models.retrieve("claude-fable-5-2")
m.max_input_tokens   # context window (int)
m.max_tokens         # max output tokens (int)
```